A support lead named Tomás has collected his team's escalation instructions in a folder on his laptop and asks the admin whether he can just send it over for Claude Tag to use. The admin can upload it through organization settings, but the file has to meet three conditions first.

The format must be a `.zip` or `.plugin` archive. The size must be no more than 200 MB. The contents must be a Claude Code plugin, which is a package that bundles one or more skills, each skill being a set of instructions that teaches Claude a tool or a process. An archive of loose notes doesn't qualify. One accepted arrangement is a `.claude-plugin/plugin.json` manifest at the archive root with each skill at `skills/<name>/SKILL.md`, so Tomás arranges his instructions that way, zips them, and checks the size before sending.